In Anthropic's Python SDK, `client.messages.parse()` sends a structured outputs request, meaning one whose response follows a schema. It takes `model`, `max_tokens` and `messages`, plus `output_format`, which receives the Pydantic class itself. The result is then available on `response.parsed_output`.

```python
from pydantic import BaseModel

client = Anthropic()


class Classification(BaseModel):
    category: str
    confidence: float
    tags: list[str]
    sentiment: str


response = client.messages.parse(
    model="claude-opus-5-6",
    max_tokens=1024,
    output_format=Classification,
    messages=[{"role": "user", "content": "Classify this feedback: The app is fast, but signup confused me."}],
)

print(response.parsed_output)
```